Data handling is item 5 on the checklist used by policy-starter, the AI usage policy drafting skill in the ai-governance-legal plugin of Anthropic's claude-for-legal repository. It addresses where confidential, client or privileged data can go, data residency, vendor retention terms and the training-on-data posture. Item 6 on the same list, Training and certification, deals with who has to take training, how often, and what consequences follow if someone does not complete it.